An organization that wants its hard close three business days after month-end has to post every journal entry, automated and manual, on the first day. That same day it completes all subledger reconciliations, the bank and intercompany reconciliations and a preliminary trial balance. The second day holds all balance sheet reconciliations, tax provision, consolidation, draft financial statements, flux analysis and management review, which leaves final adjustments, hard close, the reporting package and the forecast update for the third. The close-management skill in Anthropic's finance plugin calls this schedule the Accelerated Close (3-Day Target) and labels the days T+1, T+2 and T+3.